The head of a small synthesis team has far more molecule ideas on the whiteboard than her chemists can make this month, and she would like to rank them without sending everyone off to a separate application. Inductive Bio's listing in the Claude marketplace addresses this situation. It says that when ADMET predictions (absorption, distribution, metabolism, excretion, and toxicity) are surfaced directly in conversation, scientists can evaluate compounds, triage ideas, and prioritize which molecules to synthesize without leaving their existing workflow. The reasoning is that Inductive Bio's models predict properties that determine whether a molecule can become a viable drug, so they help with deciding what to make first. Through the plugin's MCP server, her team can reach the models for LogD (lipophilicity) and pKa (acid/base ionization).